**What's a good final check for our go-live list after choosing an EFS bucket for a workspace in the Claude Console?**

Confirm that the save worked. On the **Workspaces** page, open the workspace's side panel and make sure that **Case review by** reads **My organization**. Saving a customer-owned bucket for Enterprise Frontier Safeguards (EFS, in beta) turns Anthropic Human Review off, which can take up to 2 hours.

Should the field read anything else, open the workspace on the **Data retention** page and click **Save** again, even if you've changed nothing. If you can't do that, or the field still doesn't read **My organization**, contact your Anthropic account team before you send real traffic.